An old blog post taught a crossword-construction tool's author to choose, by hand, a number of tokens that the model may spend reasoning before it answers. Now that the tool targets Claude Opus 4.8, he wonders which number suits a cryptic clue and which suits a simple fill.

The post describes extended thinking, the manual `budget_tokens` mode on earlier Claude models, where the developer picks the amount. Claude Opus 4.8 uses adaptive thinking, a different mode in which the model itself decides how much to think. The developer's control there is the effort parameter, which steers that decision and defaults to `high` for Claude Opus 4.8 on the Claude API. So the question changes from "how many tokens?" to "what effort?". The two terms are worth keeping apart when reading examples: `budget_tokens` signals extended thinking, while effort steers adaptive thinking.